`CMA_coordinate_specialist_team.ipynb` and `CMA_watch_subagents_live.ipynb` are two notebook demos in the anthropics/claude-cookbooks repository. They cover the `multiagent` and `event_deltas` features of Claude Managed Agents (CMA), Anthropic's hosted runtime for stateful, tool-using agents. These are the same `multiagent` and `event_deltas` features found in the road trip planner app, which moved to anthropics/claude-quickstarts; the notebooks present them in notebook form and stayed in the cookbooks repository.